**Can't I just pass my prompt as a string?**

*Hi! Trying my very first streaming call to the Claude API from Go. I put my prompt string into `Messages` and the compiler isn't having it. How is a user's turn supposed to look?*

`Messages` is a slice of type `[]anthropic.MessageParam`, so the prompt gets wrapped twice. `anthropic.NewTextBlock("...")` turns the string into a text block, and `anthropic.NewUserMessage(...)` turns that block into a user turn. A full streaming request in the Go SDK looks like this:

```go
stream := client.Messages.NewStreaming(context.Background(), anthropic.MessageNewParams{
    Model:     "claude-opus-5-6",
    MaxTokens: 64000,
    Messages: []anthropic.MessageParam{
        anthropic.NewUserMessage(anthropic.NewTextBlock("Suggest a name for a bakery")),
    },
})
defer stream.Close()
```

The `Model: "claude-opus-5-6"` and `MaxTokens: 64000` values match the SDK's documented example. Read the reply with `for stream.Next()` and check `stream.Err()` afterwards.